**Q: I just installed the litigation-legal plugin from anthropics/claude-for-legal. Why does setup ask what kind of litigator I am so early on?**

The plugin's `/cold-start-interview` skill branches on that answer. It asks "How do you work litigation?" and offers four options: in-house managing a portfolio; at a firm, as the associate or paralegal producing the work product; solo or small firm running a caseload; or something else, described in a sentence.

Your choice decides which parts of the interview run. In-house users get reserves and board memos, firm associates get case theory and seed briefs, and solos get caseload economics plus the firm-associate brief work. It also sets defaults for `/matter-intake`, `/portfolio-status` and `/oc-status`, along with the vocabulary of every other skill in the plugin.